The AI Fluency Index (Anthropic, February 2026) used binary classification: in each Claude.ai conversation, a behavior was marked as either present or absent. Anthropic noted that this likely misses nuance such as arguable or partial demonstrations and overlapping signals between behaviors. The index also could not see implicit behaviors that users perform without expressing them, like mentally checking Claude's claims against their own knowledge. This gap seemed especially relevant for artifacts such as code or documents, which users may evaluate through testing and practical use.